**My cleanup script removes a repository from a Claude Tag Bundle and assumes I can always put it back later. Safe assumption?**

Not for every organization. Some Claude organizations are restricted from adding repositories, plugins, credentials, or domain entries to a Bundle through the Claude Tag API (beta, Claude Enterprise organizations only). In several of those cases removal still succeeds, so you might take something out and then be unable to restore it.

Mixing operations doesn't get around the restriction. For a restricted organization, a request that adds some entries and removes others is refused as a whole, so its removals don't happen either. Before running the script, ask your Anthropic account team what your organization can change.